**My Claude Code HTTP hook returns 200 with a plain-text note for Claude, but Claude never sees it. What bodies are accepted?**

Plain text isn't accepted. Outside events with their own failure contract, such as `WorktreeCreate`, Claude Code handles 2xx responses like this:

* An empty body is success, equivalent to exit code 0 with no output.
* A JSON object body is parsed with the same JSON output schema as command hooks. If it fails schema validation, that is a non-blocking error.
* Any other body, plain text included, is a non-blocking error handled the same as a non-2xx status, and the text isn't added to Claude's context.

Return either nothing or a valid JSON object from the endpoint.